The Turf plugin for Claude Code, an infrastructure-as-code tool built on OpenTofu, has a default rule for approvals. According to its Claude marketplace listing, Claude applies a low-risk plan itself, and it asks the user before any other plan or before a destroy. This is only the default: the user's AGENTS.md or CLAUDE.md file can change it.